# Decision guide: where to put guidance for Claude Tag

A Slack channel that uses Claude Tag (Claude in Slack) can have four layers of instruction. Choose by how far the guidance should reach and who is writing it.

| You want guidance that... | Layer | How it is written |
| :- | :- | :- |
| Holds in every session of a channel, a workspace or all of Slack | Custom instructions | The instructions field on that scope's admin page, or the **Configure** link in a reply footer for the channel scope |
| Applies wherever a bundle applies | Bundle instructions | An Owner or Claude Tag admin fills in the **Instructions** section of the bundle's page |
| Any teammate in the channel can add | Channel memory | Tell Claude to remember it |
| Concerns one request | Task prompt | The requester writes it in the message |

A bundle is a set of access, such as credentials and repositories, attached to Slack, a workspace or a channel.

Three needs fit none of these layers.

**Blocking an action.** Claude reads custom instructions ahead of the conversation, and they take priority in practice, but nothing enforces them as a guardrail. They suit team conventions or a note on where tickets get filed. Use access controls to stop an action.

**Changing what Claude can reach.** Memory lets channel members shape how Claude responds in their channel. It can't alter which credentials or repositories Claude has, because those are bundle configuration.

**Reusing a claude.ai Project.** No Slack channel can be pointed at a Project, and Claude doesn't read a Project's instructions or knowledge in Slack.